Ownership is split at a company selling a Claude-powered music licensing search tool: the product lead administers the customer-facing organization, and the IT lead administers the one employees use. They plan to keep it that way after connecting the two.

Connecting them is the link step for getting Enterprise Frontier Safeguards (EFS, in beta) on an internal organization, the separate organization for staff use of Claude. Admin rights count twice. The person making the link has to be an admin of the organization carrying customers' traffic and of every organization linked to it. Once the link exists, changes in the Verification Portal can be made only by someone who is an admin of all the linked organizations.

As things stand, neither lead qualifies. One of them needs admin rights on both organizations before linking and has to keep them for later portal changes. The link itself can't be undone.